Publishing to several social platforms with one command, adding follow-up comments to form a thread in which each comment can carry its own media, and timing publication to a precise timestamp are all possible from within Claude Code. These three posting features (multi-platform posting, threaded posts and scheduled publishing) are listed on the claude.com plugin marketplace as key features of Nevo David's Postiz plugin.